**Q: Claude called `wait` while my four-minute test run is going. Do I need to keep the HTTP request alive, and when do I reply?**

Nothing has to stay open. With async tools on the Claude Messages API, the response containing the `wait` call has already returned. You hold the call, which simply means leaving it unanswered for a while. Stop holding at the first of three events: a running call has a result to send, the user sends a message, or the time limit passes. That limit is the smaller of the call's `timeout_seconds` and the wait tool's `max_wait_seconds`. Holding applies only when a call is actually running and the response called no other tool; otherwise, answer immediately.